MCP shows up in two places when an agent is configured in Claude Managed Agents, which makes the fields easy to mix up. The connection to an MCP server is one kind of entry, and the MCP toolset is another. Toolsets of both types (agent and MCP) are listed together with custom tools in the optional `tools` array. Server connections belong in a separate optional array named `mcp_servers`.